# Reference notes: the numbers in Claude Code 2.1.243

Several changes in version 2.1.243 of Claude Code, Anthropic's agentic coding tool, come with a specific figure. Each note below gives the figure and the condition under which it holds.

**About 75 MB instead of 340 MB.** This is the size of the binary downloaded for native install and auto-update on Linux x64. The reduction came from compressing the binary with zstd.

**Roughly 40–70 MB less memory per session.** The saving applies to native builds. They now load code on demand, whereas earlier they kept the whole bundle resident.

**30 seconds.** The inbox socket used for cross-session messaging, which carries messages between Claude Code sessions, closes a connection that has sent no complete line within this time. Scripts that post to the socket should connect once their data is ready.

**$2/$10 per Mtok.** Mtok means one million tokens, and this is the pricing for Sonnet 5. The release changed how it is described in two places, the `/model` picker and the bundled `claude-api` skill. Both now show it as the model's standard list price rather than a limited-time promo.